**If I deny reads on `**/.env` in the Claude Code sandbox on macOS, can a command get around it by renaming the file or because the file sits in a folder I've allowed?**

As of Claude Code 2.1.236, neither route works. That release changed the macOS sandbox in three ways for wildcard read-deny rules such as `**/.env`. First, the deny rule takes precedence even inside a region where reads are otherwise allowed. Second, when the pattern matches a directory, the rule also covers that directory's contents. Third, renaming the denied file no longer bypasses the rule. The changelog describes this change for macOS specifically.